`jwt_issuer` is the SPIRE Server setting that populates the `iss` claim in JWT-SVIDs, the signed tokens SPIFFE workloads present to Anthropic. In Workload Identity Federation for the Claude API, its value needs to agree with the URL registered as the federation issuer. A mismatch between the two is the most common SPIRE-side cause of a failed token exchange.